Every command Marek sends to his inventory server is suddenly refused, although the connection worked a few minutes earlier. A script he started before that had called a tool, and the server had asked a question nobody answered.

With the experimental `mcpdo` client (shipped in `@modelcontextprotocol/inspector`), a mid-call question from an MCP server is an elicitation. When the command ran with `--format json` or without a TTY, the call is parked on the daemon. A connection holds one parked elicitation at a time, and until it is answered, other calls on that connection are refused. Marek can clear it with the `elicitationId` the script received:

```bash
mcpdo elicitation/respond <elicitationId> --cancel
```

He could also supply the form fields as `key:=value` to let the call proceed. If he does nothing, the parked elicitation is cancelled after 10 minutes.